**Which connection each triage job in Slack needs**

To have routed Slack requests filed as tickets by Claude Tag, the channel needs an issue tracking connection like Linear or Jira. Reading earlier decisions or a runbook of settled answers stored in a document calls for a knowledge and docs connection like Notion or Google Drive. Both are optional extras. A team with neither can still run Claude Tag triage in its request channel, because the basic setup uses only what is in Slack.